**Length, tone and relationship in the /draft-response skill**

The /draft-response skill belongs to Anthropic's customer-support plugin, published in the GitHub repository anthropics/knowledge-work-plugins. It drafts customer-facing replies, and three variables shape each draft: where the message goes, what it is about, and how long the customer has been with the company.

Length follows the channel and audience. A chat or IM reply runs 1-4 sentences and gets to the point immediately. A support ticket response is 1-3 short paragraphs, structured so that it can be scanned. An email stops at 3-5 paragraphs. Escalation responses may run as long as thoroughness requires, provided that headers give them structure. Executive communication goes the other way, since the skill holds that shorter is better: 2-3 paragraphs at most, driven by data.

Tone follows the situation, through a table that the skill calls its tone spectrum:

| Situation | Tone |
|---|---|
| Good news / wins | Celebratory |
| Routine update | Professional |
| Technical response | Precise |
| Delayed delivery | Accountable |
| Bad news | Candid |
| Issue / outage | Urgent |
| Escalation | Executive |
| Billing / account | Precise |

Precise is the only label used twice, once for technical answers and once for billing and account matters.

The relationship stage then adjusts that tone. A new customer, defined as one at 0-3 months, receives a more formal and professional message with extra context, because the writer should not assume what the customer knows. Help and resources are offered proactively. An established customer, at 3+ months, receives warmer, more collaborative writing that is also more direct. Such a message can refer to shared history and should show awareness of the customer's goals and priorities.